**When the target service account must belong to the workspace**

Whether a federation rule's target service account has to be a member of the token's workspace depends on how the rule is enabled. Membership in the default workspace is implicit, so the account already belongs there. For any other workspace, the account must be a member when the rule is enabled through `workspace_ids` or `applies_to_all_workspaces`. No such check is enforced when the legacy `workspace_id` binding is all the rule has. All three fields belong to the Claude API's `FederationRule` object.